Choosing the Cloud KMS key and the Cloud Storage bucket for a project on Google Cloud's Agent Platform is subject to Anthropic's approval when they are for Enterprise Frontier Safeguards (EFS). EFS had become available in beta on November 23, 2026 on Claude Models on Google Cloud (Anthropic managed), as well as on Claude Platform on AWS and Claude Platform. The interface for setting those keys and buckets followed a day later, on November 24, 2026, also as a beta. It is called the data controls API.